**Usage tier (Claude API)**

A usage tier is the level that determines which rate limit applies to an organization's Claude API requests. Anthropic defines Claude API rate limits by tier, so the requests per minute, input tokens per minute and output tokens per minute that an organization is allowed all follow from the tier it is in. The organization's current tier and the limits attached to it are shown in the Claude Console.